**`keep` on the `clear_thinking_20251015` edit**

`keep` is the optional field of the `clear_thinking_20251015` context management edit in the beta Claude Messages API that says which assistant turns retain their thinking blocks. It accepts three forms. A `thinking_turns` object gives a count of the most recent assistant turns to keep thinking for, and older turns have their thinking blocks removed. The two alternatives to a count are the string `"all"` and the object `{"type": "all"}`.

```json
{
  "context_management": {
    "edits": [
      {"type": "clear_thinking_20251015", "keep": "all"}
    ]
  }
}
```